The main job of progress updates on Claude Platform is to keep a long agent task from looking stalled. Supported models such as Claude Opus 5.6 write these short notes between tool calls, and the app shows each one as a status line for that step, without any reasoning on screen. They suit an interface that goes quiet through long runs of tool calls. They also apply when a developer switched models and the notes between calls stopped showing as text. The Messages API display setting, `thinking.display: "updates"`, is in beta (`thinking-display-updates-2026-08-18`).